**Can I archive or annotate a Safety Case file once we've picked it up?**

*Our usual flow moves processed files into a "done" folder, or adds a reviewer name to the JSON. Fine for Enterprise Frontier Safeguards cases?*

Neither is fine here. In this beta, you shouldn't move or edit a Safety Case file in `review-cases/`, and you shouldn't delete it while its `status.type` is `open`. Anthropic updates the file in place, for instance when the case closes. If it can't find a valid file, it doesn't write a closed one, so a moved or damaged file can leave you without the closed version.

Leave the case file where Anthropic put it. What your team writes back belongs in the response file under `review-responses/` in the same bucket.